**The two tool search tool declarations in the Claude API**

The tool search tool is a server-side tool in the Claude API that lets Claude look through a large tool catalog and load only the definitions it needs. It comes in a regex variant and a BM25 variant, both available on Claude 4.5 and later models. Each variant is declared as an entry in the request's `tools` array with two fields, `type` and `name`. The JSON for each:

```json
{
  "type": "tool_search_tool_regex_20251119",
  "name": "tool_search_tool_regex"
}
```

```json
{
  "type": "tool_search_tool_bm25_20251119",
  "name": "tool_search_tool_bm25"
}
```